# Choosing how a team gets access to Claude Code

An organization can give its developers Claude Code access in six ways. The questions below narrow the choice.

**Do you want subscription accounts with central administration?** Choose Claude for Teams or Claude for Enterprise, the route recommended for most teams. These plans provide the best experience for organizations using Claude Code. Each member gets Claude Code and Claude on the web, and the organization gets centralized billing and team management.

- Pick **Claude for Teams** for a smaller team. It is self-service and includes collaboration features, admin tools, single sign-on (SSO), billing management, and server-managed settings, which configure Claude Code across the whole organization.
- Pick **Claude for Enterprise** for a larger organization with security and compliance requirements. It adds domain capture, role-based permissions, and the compliance API to what Teams offers.

**Do you prefer API-based billing?** Use the Claude Console. You work from an existing or new Console account and add users by bulk invite or through SSO.

**Should developers sign in with your own identity provider (IdP) while inference runs on a cloud provider?** Run the Claude apps gateway. Your organization hosts it, it signs developers in with your IdP, and it routes inference to the cloud provider you configure.

**Do you want to use a cloud provider as the access method itself?** Three are available: Amazon Bedrock, Google Cloud's Agent Platform, and Microsoft Foundry.

| Need | Option |
|---|---|
| Smaller team, self-service | Claude for Teams |
| Domain capture, role-based permissions, compliance API | Claude for Enterprise |
| API-based billing | Claude Console |
| IdP sign-in with a self-hosted gateway | Claude apps gateway |
| Cloud provider access | Amazon Bedrock, Google Cloud's Agent Platform, Microsoft Foundry |